**Can a Claude Code hook react when the directory changes or a file gets edited? Thinking of something direnv-like.**

It can. Claude Code 2.1.83 added two hook events for this: `CwdChanged` and `FileChanged`. As the names indicate, the first concerns a change of the current working directory and the second concerns a change to a file. Anthropic's changelog describes their purpose as "reactive environment management" and names direnv as its example, so your use case is the one the release had in mind. Both events were new in 2.1.83, so you need that version or a later one to use them.